**Q: Running Claude Code on Bedrock. What still goes to Anthropic, and where do the model calls go?**

With Claude Code configured for Bedrock or Vertex and `CLAUDE_CODE_DISABLE_NONESSENTIAL_TRAFFIC` set, only essential telemetry is sent to Anthropic. All model API requests go directly to your own Bedrock or Vertex endpoints.

Both conditions belong to that answer: Claude Code has to be set up for Bedrock or Vertex, and `CLAUDE_CODE_DISABLE_NONESSENTIAL_TRAFFIC` has to be set. Note too that the setting doesn't reduce traffic to Anthropic to zero, because essential telemetry continues to be sent. In your Bedrock setup, then, the model requests travel to your Bedrock endpoint, and Anthropic receives essential telemetry only.